**Finding a working chat app built on a managed agent**

Developers who want a chat application that they can run, with an autonomous agent behind it, have three Anthropic examples to choose from. One is built with Vercel's Chat SDK, another with assistant-ui, and a third with CopilotKit (AG-UI). All three connect the framework to Claude Managed Agents, which is in beta on Claude Platform. The code lives on GitHub in `anthropics/claude-quickstarts`, in the directories `managed-agents/chat-sdk`, `managed-agents/assistant-ui`, and `managed-agents/copilot-kit-ag-ui` respectively.